"What will land on my desk when the valuation step is done?" asks a director of research who has to schedule review time for a new coverage report. His team uses the initiating-coverage skill from the equity-research plugin in Anthropic's anthropics/financial-services repository.

Task 3 (Valuation Analysis) of that skill produces a valuation analysis of 4-6 pages plus Excel tabs. It has five parts:

- a discounted cash flow (DCF) analysis with sensitivity tables
- a comparable companies analysis
- precedent transactions, if applicable
- a valuation football field
- a price target and recommendation

Precedent transactions is the only item marked as conditional, so he should expect the other four each time. The repository's README says every output is staged for human sign-off, which makes the price target and recommendation a draft for him to verify.